Whether people may pick "Always allow" for MCP tools that lack a read-only marking can be controlled separately in Claude Desktop on 3P, the third-party deployment of the app. The control matters only when persistent approvals exist at all, since it has no effect while `mcpPersistentAlwaysAllowEnabled` is off. It arrived in version 19.9903.0 as a boolean with the label "Allow persistent approvals for write tools", and its key is `mcpWriteToolsAlwaysAllowEnabled`.